**Q: How do I stop Claude from charging off in the wrong direction when I hand it a fix in Slack?**

Ask for the plan before the work. When you hand a task to Claude Tag in Slack, for example by pasting a link to a thread that describes a fix, add a line that tells Claude to post its plan first:

```text
@Claude read the thread linked below and take over the fix it describes. Post your plan here before changing anything.
```

The second sentence gives you a checkpoint. Claude posts the plan in the thread where you asked, and you can redirect it before it starts changing anything.